**Required fields of a Claude Code prompt hook: `type` and `prompt`**

A prompt hook in Claude Code, which asks an LLM to evaluate an event, needs two fields. The `type` field must be `"prompt"`. The `prompt` field holds the text that is sent to the LLM. Inside that text, `$ARGUMENTS` is a placeholder for the hook input JSON. If the placeholder is left out, the input JSON is appended to the prompt.

```json
{
  "type": "prompt",
  "prompt": "Evaluate if Claude should stop: $ARGUMENTS. Check if all tasks are complete."
}
```